Unlike the other email settings, `mail.password` is environment only on a self-hosted Claude Managed Agents server. It holds the password for `mail.username`, and you supply it as `CMA_MAIL__PASSWORD`. On Docker Compose, the variable goes in `.env` with the value in single quotes:

```text
CMA_MAIL__PASSWORD='your-password'
```

The remaining six email settings belong in the settings file on both Docker Compose and Kubernetes.